Your service asks users to sign in with OAuth, or it issues a client secret, and you want Claude to reach it from Slack. Skip the credential calls of the Claude Tag API here. That beta API, available only to Claude Enterprise organizations, adds Bundle credentials for services that take an API key, password or private key. For other methods, open claude.ai and add a connector to the Claude Tag Bundle.